**Adopting async tools when the app already has a tool called `wait`**

Rename first, declare second. An app that moves to async tools in the Claude Messages API has to give its own `wait` tool another name and update that tool's past calls in `messages` to match. After that, the real wait tool can be added to `tools`. A matching name doesn't make a custom tool the wait tool, so sending a running or late result with only the custom one yields the 400 error `a request with a running or late result needs an entry for the wait tool`.